**Q: What do the headings in the `claude plugin list` output mean?**

Claude Code sorts the human-readable list by how each plugin gets loaded, with one heading per route:

* `Installed plugins:` covers plugins you installed from a marketplace.
* `Session-only plugins (--plugin-dir / --plugin-url):` covers plugins that those flags load in the same command.
* `Skills-directory plugins (.claude/skills/*):` covers plugins that Claude Code found in a skills directory.
* `Synced from claude.ai` covers plugins synced from your claude.ai account.
* `Built-in plugins:` covers plugins built into Claude Code.

The `Built-in plugins:` group requires Claude Code v2.1.332 or later, so an older version won't show it.